**How to shut down an MCP stdio server from the client**

These steps apply to a Model Context Protocol (MCP) client that launched its server as a subprocess using the stdio transport, under specification version 2026-07-28. The client SHOULD follow them in order.

1. **Close the input stream to the child process.** The server then finds its standard input closed, or its reads return end-of-file. This is the primary graceful-shutdown signal and the only portable one.
2. **Wait for the server to exit.** Servers SHOULD exit promptly when they see that signal, and a server that does so reduces the need for the third step.
3. **Terminate the process by force only if it has not exited within a reasonable time.** Use the mechanism appropriate for the operating system.

The mechanism for the last step depends on the platform:

| Platform | Forced termination |
|---|---|
| POSIX systems | Typically `SIGTERM` first, escalating to `SIGKILL` |
| Windows | `TerminateProcess` or Job Objects, since POSIX signals are not available |

The whole sequence looks like this in language-neutral pseudocode:

```
close the server's stdin
wait a reasonable time for the process to exit
if it is still running:
    on POSIX:   send SIGTERM, then escalate to SIGKILL
    on Windows: use TerminateProcess or a Job Object
```

A client that begins with a signal skips the graceful path, and the same code would not carry over to Windows.